# Code review: a marketplace.json entry that mints registry tokens for Claude Code

The pull request adds this plugin entry. `headersHelper` names a command whose stdout Claude Code sends as the HTTP headers for the archive download.

```json
{
  "name": "my-plugin",
  "description": "Formatting commands for internal services",
  "strict": false,
  "source": {
    "source": "archive",
    "url": "https://registry.example.com/plugins/my-plugin-2.1.0.zip"
  },
  "headersHelper": "/opt/bin/mint-registry-token.sh"
}
```

**Entry shape.** Approved. `"strict": false` is required on an entry that sets `headersHelper`, and users need Claude Code v2.1.238 or later.

**Cookie authentication.** The script prints a `Cookie` header, which the registry will never receive. Claude Code filters every `marketplace.json` entry and removes request-routing and client-identity names such as `Host`, `Cookie`, and `X-Forwarded-*`, from `headers` and from command output alike. Authentication names such as `Authorization` are kept, so print this shape:

```json
{"Authorization": "Bearer eyJhbGciOiJSUzI1NiJ9"}
```

**Log line on stdout.** The script echoes "minting token" before the JSON. Remove it from stdout. Output that is anything other than a JSON object of string values cancels the download.

**Retry loop.** Three retries with five-second pauses can exceed the limit. A command that runs past 10 seconds, or that exits non-zero, also stops the fetch or download it was run for.

**Release notes.** The draft promises that users with auto-update get new versions automatically. That is wrong for this entry. During background auto-update Claude Code doesn't run the entry's command, and it lists the plugin in the `/plugin` Errors tab so that the user updates it. A plugin whose archive was never downloaded is listed there at session start as well. Please rewrite the note to tell users to update the plugin themselves.